An engineer at a construction firm connects a blueprint-archive MCP server to Claude Enterprise through an MCP tunnel. She'd like Claude to register itself with the identity provider, and she also wants it to ask for a write permission that the MCP server doesn't advertise anywhere.

Those two wishes conflict under the **Tunnel OAuth configuration**, the connector setting that holds the OAuth values. With dynamic client registration, Claude registers whichever scopes the MCP server names in its `401` response. When that response names no scopes, Claude falls back to `scopes_supported` in the server's protected-resource document, `/.well-known/oauth-protected-resource`.

Every entry in the **Requested scopes** field must be one of those registered scopes. Since her write scope isn't, she registers her own OAuth client with the authorization server, records its client ID, and leaves **Registration endpoint** blank.